`metricool-insights` is a skill in the Metricool Social Media Management plugin for Claude that reports how the user's accounts are doing in Metricool. It reads the last 30 days of every connected network. Its report starts with the whole brand at a glance, and it names the best post and the one thing to fix first.